**A missing check or a missing alert email on self-hosted Claude Managed Agents**

You turned on Claude's daily review of agent sessions for your self-hosted Claude Managed Agents server, but one check never ran. Or you expected an email alert about new high-risk sessions, and no message reached you. Both symptoms involve risk detection, the feature that flags risky agent behavior such as prompt injection or sandbox escape. Keep two conditions in mind: alerts depend on connecting a mail server once, and some servers can't run risk detection at all. Help for fixing an unrun check or an undelivered email is found under risk detection troubleshooting.